The operations bot at a trivia-game studio already manages members and workspaces with a Console Admin API key. Now its developer has three new requests: cap the staging workspace, summarize how the engineers use Claude Code, and show which network addresses are permitted. He expects to ask for three more credentials.

The existing key covers all of them, because a Console Admin API key has no scopes and reaches more than the Admin API.

* The Rate Limits API reads the organization's rate limits and sets workspace limits, which handles the staging cap.
* The Claude Code Analytics API reports on Claude Code productivity.
* The key can read the IP allowlist through endpoints that are in beta.

All of this applies to the Claude Console organization in which the key was created.